A plugin marketplace for Claude Code is a repository from which plugins are installed, and it can be hosted on a GitHub Enterprise Server (GHES) instance to distribute internal tooling across an organization. Its structure is identical to that of a marketplace on github.com. What varies is installation and credentials, which depend on the surface where the marketplace is added: the Claude Code CLI and desktop, managed settings, claude.ai organization plugin settings, claude.ai user settings or cloud sessions. GHES support is available for Team and Enterprise plans.